**The shared reference store pattern (Python)**

A shared reference store is one read-only memory store (beta) attached to many Claude Managed Agents sessions. It holds standards, conventions, or domain knowledge and stays separate from each session's own read-write store. In the Python SDK, a session lists both, here `shared_store` and `own_store`:

```python
session = client.beta.sessions.create(
    agent=agent.id,
    environment_id=environment.id,
    resources=[
        {
            "type": "memory_store",
            "memory_store_id": shared_store.id,
            "access": "read_only",
        },
        {
            "type": "memory_store",
            "memory_store_id": own_store.id,
            "access": "read_write",
        },
    ],
)
```